Not every gap between an estate plan and a household's accounts sends an asset to the wrong person. When a trust is only partly funded or an account is the wrong type, the titling stops the plan from working as intended without misdirecting anything outright. When a beneficiary designation is absent but a plan default or contingent structure still covers it, or documentation has a minor gap, the item ranks lower still. Anthropic's estate-and-tax-brief skill, in the Claude for Financial Advisors plugin, labels the first kind Medium and the second kind Low.